**How to diagnose a failed session join with the Zoom Video SDK on Windows**

These steps follow the "Common Issues" troubleshooting guide in the Zoom plugin for Claude.

1. Check whether callbacks arrive at all. If `joinSession` returns success but `onSessionJoin` never fires, the app is missing a Windows message loop. Add one:

```cpp
while (!done) {
    MSG msg;
    while (PeekMessage(&msg, NULL, 0, 0, PM_REMOVE)) {
        TranslateMessage(&msg);
        DispatchMessage(&msg);
    }
    Sleep(10);
}
```

2. If you have an error code in the range numbered from 1000, treat it as an authentication problem. For 1001 (Auth_Error), check the JWT token. For 1002 (Auth_Empty_Key_or_Secret), provide credentials, and for 1003 (Auth_Wrong_Key_or_Secret), verify them. Code 1004 (Auth_DoesNot_Support_SDK) calls for checking the SDK version, and 1005 (Auth_Disable_SDK) calls for contacting Zoom support.

3. If the code is in the range numbered from 3000, it is a session error. Code 3001 (Session_Join_Failed) means you should check the session name and token, and 3002 (Session_No_Rights) means you should check permissions. With 3003 (Session_Already_In_Progress), leave first. With 3005 (Session_Reconnecting), wait for the reconnect. Provide the password for 3008 (Session_Need_Password), and check the password for 3009 (Session_Password_Wrong).

4. For error 3001 in particular, the guide names an invalid JWT token or session name as the cause. Confirm three things in order: that the token is valid and has not expired, that the session name matches the token, and that the token has the correct role, either host or attendee.